**Where does the beta name go in my language?**

Passing a beta to a Files API call looks different across the Anthropic SDKs. Rust adds it with `.add_beta()` and Java with `.addBeta()`, both under `client.beta().files()`. C# and Go capitalize: betas go in `Betas`, under `client.Beta.Files`. Python, TypeScript and Ruby use lowercase `betas` with `client.beta.files`. PHP also uses `betas`, on `$client->beta->files`, and keeps the related classes in `Anthropic\Beta`.